Recall of 0.55–0.70, precision of 0.70–0.85 and an F1 of 0.60–0.75 were recorded when `claude-haiku-4-5` extracted relations between entities and was scored against a hand-labeled gold set. A new run may land elsewhere, as non-determinism in the model changes results each time, and the ranges are offered only as indicative. These numbers are the relations row of the expected baseline in the README for Anthropic's claude-cookbooks knowledge graph evaluation.